**Changing IDE auto-connect for one Claude Code session**

To turn automatic IDE connection on or off for just one Claude Code session, use the `CLAUDE_CODE_AUTO_CONNECT_IDE` override, which wins over the saved preference whichever way that preference points. To change the preference itself, run Claude Code outside a VS Code or JetBrains terminal, open `/config`, and find **Auto-connect to IDE (external terminal)**. That item corresponds to the `autoConnectIde` key in `~/.claude.json`.